**If my property names are all generic, is a strict Claude tool schema automatically clear of PHI problems?**

Generic names handle only one of four places. In a tool with `strict: true`, which makes Claude's inputs follow your JSON Schema, the `input_schema` must have no protected health information (PHI) in any of these:

1. Property names
2. `enum` values
3. `const` values
4. `pattern` regular expressions

A property with a neutral name can still break the rule if its `enum` lists patient names or its `const` or `pattern` encodes someone's identifier. The Claude API caches compiled schemas apart from message content, without the PHI protections that prompts and responses get. Strict tool use is HIPAA eligible when PHI appears only in message content.